**Removing and rearranging parts of a form from Claude**

Tools named for removing parts of a form (`remove_blocks`, `remove_pages`, `remove_questions`) and tools named for changing their position (`move_blocks`, `reposition_pages`, `reposition_questions`) appear together in one Claude marketplace listing. Three more block tools sit beside them: `create_blocks`, `configure_blocks` and `list_blocks`. All nine belong to the Tally plugin for Claude, whose purpose is creating Tally forms faster with AI.